Starting over with the Long-Horizon Coding Agent Demo, Anthropic's archived AWS re:Invent 2025 repository, means clearing state in both GitHub and AWS. On GitHub, the `agent-runtime` branch must go (local and remote, taking all generated code with it) and open `agent-building` issues must be closed. In AWS, the SSM parameters are cleared, the S3 buckets for screenshots and previews are emptied, and CloudFront caches are invalidated. A single command covers all of it:

```bash
make reset
```

The next build begins when someone opens a new GitHub issue and adds a reaction to it.